A team lead named Adaeze is deciding whether a Claude plugin would help her mobile group with everyday chores: tests, crashes, command-line tooling and an aging test suite. She needs to know which jobs it covers.

The Dart and Flutter plugin for Claude lists these among its skills:

- dart-add-unit-test writes and organizes unit tests using `package:test`.
- dart-build-cli-app covers patterns and structure for Dart command-line interface (CLI) applications.
- dart-collect-coverage collects coverage and creates an LCOV report.
- dart-fix-runtime-errors fetches a stack trace, applies a fix and verifies it via hot_reload.
- dart-generate-test-mocks generates mock objects with `package:mockito` and `build_runner`.
- dart-migrate-to-checks-package replaces `package:matcher` functions such as `expect` with `package:checks` equivalents.

Four of these six deal with testing, one with runtime errors and one with CLI applications. The plugin also includes the Dart MCP Server, which runs on the user's own computer.